`src/bot.ts` is the file to edit when moving the Chat SDK × Claude Managed Agents quickstart's research analyst (`managed-agents/chat-sdk` in anthropics/claude-quickstarts) to another chat surface; swapping a few lines there makes the move. The platform's app is set up first, following the Chat SDK adapter docs at chat-sdk.dev/adapters. Porting notes are in the quickstart's `skill.md` under the heading "Two held streams, no webhooks". Design notes live in `CLAUDE.md` and `skill.md`.